**Using Plan Mode for a new feature in Claude Code**

Plan Mode lets Claude Code plan a feature without editing source files. Open your project's root directory and start Claude Code:

```
claude
```

Press Shift + Tab until the status bar shows plan mode on, then write a descriptive prompt, such as:

```
My app needs a dark mode implemented across the entire app. Can you create a toggle switch on the header that allows a user to toggle between light mode and dark mode? I need you to find a good contrast color that works based on my existing light theme.
```